**Browser tool use blocks in the Claude Messages API**

`BrowserMiddleClickToolUseBlock`, `BrowserMouseMoveToolUseBlock`, `BrowserNavigateToolUseBlock`, `BrowserNewTabToolUseBlock` and `BrowserReadConsoleToolUseBlock` are types in the Claude Messages API, each representing a call to one action of the browser toolset. All of them carry the same six fields. `type` is `"tool_use"`, which is also its default, and `id` is a string that matches `^[a-zA-Z0-9_-]+$`. Next come `caller`, an `input` particular to the action, a `name` fixed for that block type, and `toolset_name: "browser"`. The navigate block shows the layout:

```
BrowserNavigateToolUseBlock
  type: "tool_use"
  id: string
  caller: ToolUseCaller
  input: BrowserNavigateInput
  name: "navigate"
  toolset_name: "browser"
```